Parcha offers AI agents that help fintechs and banks carry out financial crime compliance. It is listed under Business intelligence in Anthropic's "Powered by Claude" directory, a curated list of businesses that use Claude. Parcha's listing says Airwallex, Pipe, Flutterwave and IG use the agents for three tasks: business due diligence, reducing false positives in AML (anti-money laundering) screening, and verifying documentary evidence in real time.